The same `webhook-id` and the same signature can appear on two connection attempts to an AI security server, the service that returns allow or deny verdicts. This happens only when the first connection attempt failed: 100ms later Anthropic makes one further attempt, with no fresh time added to the timeout budget. A response of any kind ends the matter, so an error status won't prompt a redelivery. That is the entire retry policy of Inference hooks, a feature for Claude Enterprise organizations only.